**I can never remember exact file names. Can Claude still track things down in my Dropbox, or do I need the full title?**

A name is only one of four ways to search. The Dropbox plugin for Claude, which connects Claude to your Dropbox account, can search files and folders by name, keyword, type, or location. It can also browse metadata, meaning descriptive details about a file or folder, for both files and folders. One of the example requests in the plugin's marketplace listing draws on that kind of detail: "Summarize this Dropbox file and tell me when it was last modified." Searches cover files that you already have access to in Dropbox.